Real-time, REST, hosted/OAuth and local are the labels given to four Model Context Protocol (MCP) server types: WebSocket, HTTP, SSE and stdio respectively. Example configurations exist for three of them, namely stdio, SSE and HTTP, beside reference docs on server-types, authentication and tool-usage. Phrases such as "configure .mcp.json", "integrate MCP" or "add MCP server" trigger the skill holding this material, which is mcp-integration in Anthropic's plugin-dev toolkit for Claude Code plugins.